# Activity Feed and transparency log, side by side

An organization with Access Transparency enabled on Claude Platform meets its `anthropic_access` and `cmek_preserve` events in two places. The Activity Feed serves them. The transparency log, which Anthropic maintains separately for each organization, commits to them in a signed, append-only Merkle tree, so that the customer can verify that no committed event was later removed or altered.

| | Activity Feed | Transparency log (beta) |
|---|---|---|
| Credentials | Compliance API key and scope | The same key and scope, nothing extra |
| Order of writing | Serves the event second | Receives the event first, once it is eligible for the feed |
| Form of the event | Served fields | A leaf: the documented fields in a deterministic serialization |
| Link between them | `transparency_log_leaf_index` on the event | The leaf at that position, counted from zero |

## Reading the link correctly

An event with `transparency_log_leaf_index` equal to 4 claims the fifth leaf. The number says where to look and is not evidence. Verify inclusion, meaning a proof that the event is at that position under a signed checkpoint, before treating the event as committed.

## Where the two forms differ

The feed can show more than the leaf holds. A successful proof establishes that the leaf fields are byte-for-byte identical to what Anthropic committed. It says nothing about served fields that are absent from every leaf version, `workspace_uuid` among them. If events acquire an additional field in the future, proofs cover it only after a leaf version takes it in.

## Stability

The log's endpoints and response shapes can change while it is in beta, even though access to it uses the credentials already set up for the feed.